In Claude Platform, the agent MCP server picker filters MCP tunnels (research preview) by two conditions. A tunnel has to belong to the workspace of the current session, and it has to have at least one active certificate. A tunnel that misses either condition is left off the list. Registering a CA certificate resolves the certificate condition, and opening the session in the workspace where the tunnel was created resolves the workspace condition.